**How long is the TXT record for proving a Linked billing app's domain valid? Our DNS team works through tickets slowly.**

Thirty days, counted from the moment the Claude Console first displays the record, not from when your team adds it. If the ticket takes longer, clicking **Check** tells you the record has expired. Click **Get a new record** and have the new value added to your DNS. Leave margin in the schedule, because a DNS change can need up to 48 hours to take effect. After the domain reads **Proven**, it stays proven. This applies to Linked billing apps in Claude Platform OAuth, currently in beta.